**Q: I saw a plugin called Definely while browsing Claude add-ons. What is it, and who is it meant for?**

Definely appears in the plugins section of the Claude marketplace, where its tagline reads "Structured contract review tools for legal teams." The intended users are therefore legal teams reviewing contracts. The listing, at claude.com/marketplace/plugins/definely, has an "Add to Claude" link, which is how you add it to Claude. Definely provides its tools through an MCP server (MCP is the Model Context Protocol, used to connect AI assistants to outside tools), and the listing describes that server as giving assistants access to contract structure.